A warehouse robotics team wants its diagnostics agent to have a tool that halts a conveyor line, gated so that the call doesn't simply go through. The first design puts the tool's handler in the same container where the agent executes commands, because that is the quickest thing to wire up.

That layout undermines the gate. The team uses a self-hosted sandbox with Claude Managed Agents (beta), where a permission policy determines whether a tool call from the model runs. Anthropic has no means of enforcing that policy against code executing on the worker's host. Such code, including `bash` commands issued by the agent, can reach a custom tool's implementation or credentials directly.

Whenever a custom tool depends on the `always_ask` or `auto` policy, serve it from a process that is out of the sandbox's reach. For the conveyor tool, that means moving the handler and its credentials out of the agent's container.